A junior developer reads a review note that says only "This cookie handling is insecure." He accepts that something is wrong but has no idea what to change. Anthropic's guide "Scaling agentic coding across your organization" recommends that teams using Claude Code require it to propose specific, tested alternatives when it identifies a security issue, and not just flag the issue. In the guide's example, that same cookie warning should come with "Use httpOnly and secure flags with SameSite=Strict configuration." The guide gives a second example under the name automated vulnerability remediation, in which "This SQL query is vulnerable to injection—here's the parameterized version" becomes part of Claude Code's standard response pattern. With that requirement in place on his team, a finding arrives together with a concrete fix that he can act on.